**Reading window size from a Claude Code mod**

A Claude Code mod that needs column and row counts, or the fullscreen state, while drawing can read `columns`, `rows` and `isFullscreen` inside its `ui.render` hook. Two points apply in the terminal and the Desktop app: the values are missing before the app finishes measuring its window, and the row count describes the whole window's height. All three values live on `e.viewport`.